The ID `claude-3-5-haiku-20241022` belongs to Claude Haiku 3.5. Developers using it were notified on December 19, 2025 that Anthropic had deprecated the model and scheduled its retirement on the Claude API. The retirement happened on February 19, 2026, leaving the model unavailable, with requests to it failing. Anthropic's recommended replacement is `claude-haiku-4-5-20251001`. These dates describe Anthropic-operated platforms, while Amazon Bedrock and Claude Models on Google Cloud (Google managed) follow schedules set by their operators.